Only the on-call channel needs Claude to read alerts, and Kwame, the admin, doesn't want the key switched on across Slack even briefly. In Claude Tag he can connect a service for one workspace or channel by starting from that place's page instead of the **Claude's connectors** tab.

1. Go to **Organization settings > Claude Tag**. Under **Claude's access**, select the **Channels** tab and open the workspace's or channel's page.
2. Click **Add** under **Claude's access** and select **Connector**.
3. On the dialog's **Connectors** tab, select the service under **Connect new**, or **Custom connector** for a service that isn't listed, and click **Continue**.
4. Enter the credential from the service's dedicated account and click **Connect**.

The credential is added only to that place. Kwame opens the channel's page, because a workspace's credential reaches every channel in it. He needs the **Owner** role or the **Claude Tag Admin** permission.